An engineering lead at a small firm wonders whether adopting a new AI model will tie up her developers for months and whether the vendor will help when questions come up. Quillit's experience with Claude offers one data point. Anthropic's case study describes the implementation at Quillit, Civicom's qualitative research product, as straightforward, with the team quickly learning to work with Claude. Product Manager Jason Deniega said, "We're very satisfied with Claude's performance and the support from our Anthropic account manager." He also explained what Quillit's clients care about most: "Accuracy and peace of mind around data concerns are top priorities for our clients, and we wanted Quillit to deliver on that promise."